**Questions and Answers: How data-consolidate Affects Other Skills**

*What is data-consolidate?*
It is the skill in Anthropic's Claude for Manufacturing plugin that joins a plant's scheduled exports and connector data into one working dataset. It writes nothing back to any system of record.

*Which skills use its output?*
The dataset feeds `quote-build`, `daily-production-report` and every reporting skill. They read it in place of the raw sources.

*When does it run relative to them?*
The plugin groups skills into numbered chains. For quoting, data-consolidate is the second step of Chain 1, "RFQ to quote," placed between `customer-inquiry-intake` and `quote-build`. For daily reporting, it opens Chain 3, "Morning plant pulse," as step 1 and feeds `daily-production-report`.

*What happens if the join is wrong?*
The skills that depend on the dataset become wrong too, and the skill's instructions warn that those errors are hard to debug.

*Does it reconcile units so that downstream totals add up?*
No. Where two sources use different units, Claude is told to flag the values and not to sum them. The skill gives a specific case: a routing (a part's list of operations) stated in minutes, with actual times recorded in hours. Both rows are flagged, and the dataset holds no converted value.

*Which plant number does it improve?*
None directly. The skill describes its metric as "Enabling only," meaning that it does not move a plant number by itself. It is judged by whether the downstream skills are able to run.